A result made of `tool_reference` blocks, the kind that custom tool search returns, can't belong to an async call on the Claude Messages API. An async call is one that the application first answers with `status: "running"` and completes later. For a call whose result has these blocks, skip that first step. Let the tool finish, then answer the call with a single final result (a `tool_result` that isn't marked as running) that has only `tool_reference` blocks in it.